**The `user_actor` object**

`user_actor` is the `type` of the object representing a user within the organization in the response of the Claude API's Approve Spend Limit Increase Request endpoint. It can appear as `actor`, the submitter, or as `resolved_by`, the approver.

```json
{
  "deleted": true,
  "email_address": "email_address",
  "name": "name",
  "type": "user_actor",
  "user_id": "user_01WxYzAbCdEfGhJkMnPqRsTu"
}
```

`name` and `email_address` are null when the account is unavailable or deleted, and `deleted` is true only for deleted accounts.